Cresta Conductor is a natural language agent builder that helps teams turn complex business context into production-ready agents. A user describes what they want to build. Conductor then guides the work, starting from a grounded blueprint and continuing through implementation, evaluation, and optimization. Cresta, a customer experience company, built the product on the Claude Agent SDK.